**Exaforce and the Claude Compliance API**

Exaforce ingests activity, chat, and file data from Anthropic's Claude Compliance API into the Exaforce Agentic SOC Platform (SOC stands for security operations center). Security teams get a governed, SOC-ready view of Claude usage, where they monitor, detect, and investigate risky activity alongside their broader security signals. The Compliance API is available to Claude Enterprise plans and Claude Platform customers. Conversation content such as chats comes from Claude Enterprise and is not available through the API for Claude Platform.